**Missing sign-in or missing local Code session**

Two simple checks address common trouble with a plugin's remote MCP server in Claude Desktop on 3P (third-party). Whether the user has signed in to the server is the thing to verify for the message "Claude can't access `<server-name>`." A running local Code session that loads the plugin is the other need, and starting one is the answer to "Open a Code session that loads this connector, then try again".